An organization on Claude Platform might want Zero Data Retention with its own bucket, and also want control over the encryption key or human review on Anthropic-managed storage. The first capability is Enterprise Frontier Safeguards (EFS), in beta for eligible organizations, and the second is Enterprise Data Controls. Both come from one acceptance, of the EFS and Enterprise Data Controls terms. For EFS, that route is open only if the organization doesn't process protected health information (PHI).